**Forum thread: "No constant for the new model in my Anthropic Java SDK. Am I stuck?"**

> A Claude model came out after the SDK version we're pinned to, and `Model` has no constant for it. We also want to try a newer beta header. Do we have to wait for a release?

**Answer.** No. `Model` and `AnthropicBeta` aren't closed Java `enum` types. The SDK made them open classes because a plain `enum` could cause runtime exceptions once the Claude API responds with a value it doesn't contain. A side benefit is that each class has an `of(String)` factory accepting any string:

```java
import com.anthropic.models.beta.AnthropicBeta;
import com.anthropic.models.messages.Model;

Model model = Model.of("some-new-model");
AnthropicBeta beta = AnthropicBeta.of("some-new-beta-2026-01-01");
```

For the model there is a shorter route, since the builder has a `String` overload that calls `of(...)` for you:

```java
import com.anthropic.models.messages.MessageCreateParams;

MessageCreateParams params = MessageCreateParams.builder()
    .model("some-new-model") // same as .model(Model.of("some-new-model"))
    .maxTokens(1024L)
    .addUserMessage("Hello, Claude")
    .build();
```

Builder methods that take these types often have such an overload, but don't count on it for every method. Where it's missing, call `of(...)` yourself.

> Then why not use strings everywhere and forget the constants?

**Answer.** You would lose auto-complete and deprecation warnings, which typed constants such as `Model.CLAUDE_OPUS_5` give you. The string forms are primarily for undocumented or not yet supported values while you wait for an SDK release that includes them. When the constant exists in your version, use it.